A gateway ARN points to the MCP (Model Context Protocol) server of the example Managed Agents agent on Amazon Bedrock. The ARN is `arn:aws:bedrock-agentcore:us-east-1:111122223333:gateway/example-gateway-a1b2c3d4e5`, stored under the key `gateway_arn`. Next to it are a `name` of `example-mcp` and a `type` of `aws_agentcore_gateway`. In the example response of the beta Get Agent (Amazon Bedrock) endpoint of the Claude API, these three keys make up one entry of the `mcp_servers` array.